**Preview, confirm, re-sync: a Managed Agents edit cycle**

A new agent definition can be inspected before anything changes on the Claude API. Anthropic's `ant` CLI (2.18.0 or later) offers a read-only look at the plan with all fields, then an interactive run that waits at a terminal for yes, no or details. Once files are tracked in `claude-lock.json`, the record of resource IDs, all of them can be reconciled without listing any.

```sh
ant apply --dry-run -v agents/summarizer.md   # preview only
ant apply agents/summarizer.md                # plan, then prompt
ant apply                                     # everything already tracked
```

All three steps are forms of `ant apply`.